**Models offered by Claude Models on Google Cloud (Anthropic managed)**

Claude Models on Google Cloud (Anthropic managed) offers five model families, under these IDs:

* **Fable:** `claude-fable-5-2`, `claude-fable-5-1`, `claude-fable-5`
* **Mythos (limited availability):** `claude-mythos-5-2`, `claude-mythos-5-1`, `claude-mythos-5`
* **Opus:** `claude-opus-5-6`, `claude-opus-5-5`, `claude-opus-5`, `claude-opus-4-8`, `claude-opus-4-7`, `claude-opus-4-6`, `claude-opus-4-5-20251101`
* **Sonnet:** `claude-sonnet-5-6`, `claude-sonnet-5-5`, `claude-sonnet-5`, `claude-sonnet-4-6`
* **Haiku:** `claude-haiku-5-5`, `claude-haiku-4-5-20251001`

Claude Opus 4.5 (`claude-opus-4-5-20251101`) is deprecated.